Hitting rate limits during evening peaks, the developer of a fitness-coaching chat app hopes that dropping the API key for short-lived tokens from the company's identity provider will bring fresh capacity, or at least let one token draw on two workspaces.

Neither happens with Workload Identity Federation. A federated token, the short-lived Anthropic access token returned in exchange for a workload's signed JWT, is scoped to exactly one workspace. It follows that workspace's rate limits and usage attribution, the same as an API key does.

If the app federates into the workspace that its key belonged to, its Claude API calls face the same limits and are attributed to the same workspace as before. Acting in a second workspace takes a token scoped to that workspace, and the app's service account must be a member there.